**I'm fairly new to the Anthropic Java SDK. The org member list method wants a `params` argument, and I expected to just pass the number 10. How do I make that object?**

You build it with a builder. Admin API parameters in the Java SDK come from builder classes under `com.anthropic.models.beta.organization.*`. For the member list the class is `UserListParams`: call `builder()`, set the fields you need, and finish with `build()`.

```java
var params = UserListParams.builder().limit(10).build();
client.beta().organization().users().list(params);
```

The number 10 goes into `.limit(10)` on the builder, and the built object is what `list` receives. Other Admin API calls in Java take builder params from the same package tree. The Admin API, used to manage your organization, is included in SDK releases from August 26, 2026 on.